**Worked example: triaging a support ticket with the PHP SDK**

A helpdesk application needs two values from each ticket: a one-line summary and a flag for whether a refund was requested. Claude's structured outputs fit this, because they make the response conform to a JSON schema included in the request. Here the schema is a raw one, written as an associative array.

```php
use Anthropic\Messages\OutputConfig;
use Anthropic\Messages\JSONOutputFormat;

$client = new Client();

$message = $client->messages->create(
    maxTokens: 1024,
    messages: [
        [
            'role' => 'user',
            'content' => 'Triage this ticket: My headphones arrived cracked and I want my money back.',
        ],
    ],
    model: 'claude-opus-5-6',
    outputConfig: OutputConfig::with(format: JSONOutputFormat::with(schema: [
        'type' => 'object',
        'properties' => [
            'summary' => ['type' => 'string'],
            'refund_requested' => ['type' => 'boolean'],
        ],
        'required' => ['summary', 'refund_requested'],
        'additionalProperties' => false,
    ])),
);

$textBlock = array_find($message->content, static fn ($block): bool => $block instanceof \Anthropic\Messages\TextBlock)
    ?? throw new \RuntimeException('Expected a text block in the response.');
$ticket = json_decode($textBlock->text, associative: true);
```

The JSON arrives in a text block, and `json_decode()` turns it into a PHP array.

Now imagine the product team asking for order lines, shipping details and customer history. Each new nested object needs its own `'additionalProperties' => false`. Each new keyword has to be a supported feature, or the API answers with a 400 error. The schema as a whole also has a ceiling: the structured outputs schema rules impose complexity limits, so check an expanding schema against them.

A raw array isn't the only support the SDK gives. Schema-transforming helpers come with the Claude SDKs, and PHP has its own helper options for structured outputs, as do Ruby and Java. A colleague porting this triage step to either of those languages has helper options to consider there too.